The FINALIZE BRIEF directs the last step of `/math-proof:siege`, a skill in the math-proof Claude Code plugin. The judge sub-agent first saves the incoming draft as `DIR/judge/finalize_previous_proof.md`, where DIR is the run directory. It then assembles the final `proof.md` from the best commit result among the `DIR/r3_q*.answer.md` files, or from the draft if no commit query produced better or no results exist. It repairs what it can of the gaps the verify query found and uses `python3` to check every concrete computational claim it relies on.